**Q: When a Claude Tag channel setting comes from the workspace level, the Anthropic Terraform provider gives me Slack's `T...` workspace ID there, right?**

It doesn't. The `slack_workspace` source level in the `anthropic_beta_claude_tag_slack_channel` data source holds one read-only string, `slack_workspace_id`, and that value is the workspace's identifier starting with `slws_`. A source level is the settings level that a value in `settings` comes from, and this one has the same shape under `sources.environment_id`, `sources.guest_policy` and `sources.instructions`.

Slack's own identifier for the workspace, which starts with `T` (for example `T0123ABCD`), appears elsewhere, in `slack.workspace_id`. The `slack_workspace_id` argument of `find_one_by` also expects Slack's identifier, even though it shares a name with the `slws_` attribute under `sources`. The provider is in public beta.